**Q: Everyone in the incident thread blames the afternoon deploy. How does the On-Call Kit say to start?**

With a timeline, and not with the thread. The first check in the kit's deploy-rollout triage reference (a fictional worked example in anthropics/oncall-kit) is to use the `deploys` feed and `flags` change history to list everything that changed in the 2 hours before onset: deploys, flag ramps, config template changes and infra rollouts. Pin the onset minute from metrics before reading any thread, because the reference calls it "the most discriminating fact you will get all incident."

If the blamed deploy happened after the metric moved, and onset was pinned from a thread, the reference's usual explanation is that human memory dated the onset wrong. Re-run the timeline from the metric's first bad minute.